**We rotated encryption keys, then went back to the old server. What does it need now?**

*Self-hosted Claude Managed Agents logs `sealed under a different encryption key`. Two variables, several keys, and I can't tell which pairs with which.*

The old server needs the keys from your rotation, followed by another start. Set them in the `cma-server-keys` Secret on Kubernetes or in the old `.env` on Docker Compose:

- `CMA_STORE__CREDENTIALS_ENCRYPTION_KEY` gets your newest encryption key, whichever way you went back.
- `CMA_STORE__CREDENTIALS_ENCRYPTION_KEYS_RETIRING` depends on the method. If you redeployed the old release, use the new release's value when it has one. If you restored a backup, use the key that the server had at the time you took that backup.